Path 1 of the Zoom Team Chat skill (`build-zoom-team-chat-app`, in the Zoom plugin for Claude) is the quick start for the Team Chat API, which handles user-level messaging. It has four steps. The developer confirms with the API Selection Guide that the Team Chat API is the right choice, gets credentials through Environment Setup, implements authentication using the OAuth Setup Example, and then follows the Send Message Example to send a first message.